Before the Zoom Meeting SDK is integrated into an Unreal Engine project, the engine version should be validated as compatible. The check comes first and the SDK integration follows it. This advice is one of the compatibility practices listed in the Zoom plugin for Claude, a partner-built plugin for planning, building and debugging Zoom integrations, in its Unreal Meeting SDK reference titled "Unreal Versioning and Compatibility" (`versioning-and-compatibility.md`).